eSentire, a managed detection and response (MDR) provider, faced a speed problem before building on Claude. Anthropic's case study on the company says AI-powered attacks now run at thousands of requests per second, a pace no human security operations center (SOC) team can match. eSentire needed to investigate live threats across thousands of heterogeneous customer environments and reason about attacker intent with incomplete information, bringing a senior analyst's depth to every signal and not only to those flagged as critical.